An analyst who wants to test the assumptions in a complex model can have a simpler one built as a check, and an analyst who suspects a formula error can have the existing model reviewed. Someone starting from nothing can request a discounted cash flow (DCF), leveraged buyout (LBO) or comparables analysis, with formulas and formatting. Insights can also be drawn from complex workbooks. All of these belong to the Excel capabilities of Claude for Financial Services. Where formulas are complex, the resulting models may still need manual review and adjustment.